Carla found the typo in her login settings, corrected it, and reran the same test command against her fleet-tracking server. The failure didn't change, and she has started to doubt the fix.

She is testing an OAuth-protected MCP server with the MCP Inspector, which keeps tokens and client details between runs. Because of that, it can keep failing after the authorization configuration is fixed. Adding `--relogin` discards what it kept:

```bash
npx @modelcontextprotocol/inspector --cli http://localhost:3000/mcp --transport http \
  --protocol-era modern \
  --client-metadata-url https://app.example.com/oauth/client-metadata.json \
  --method tools/call --tool-name add --tool-arg a=2 b=3 \
  --relogin
```

The command runs the login flow and calls the `add` tool, with `--protocol-era modern` selecting the 2026-07-28 protocol. The Inspector needs Node.js 22.23.4+, 24.22.1+, or 26.12.1+.